Rosa runs a small catering business and has just started using Claude to draft menus and answer client questions. She has a folder of supplier price lists, several events to plan at once, and no clear idea where to learn the basics. So far she has been guessing, or asking her nephew.

The place for her to look is the Claude collection of the Claude Help Center, found at https://support.claude.com/en/collections/4078531-claude. It is built around getting started with Claude in everyday conversations, in projects, and with files, which matches her three concerns: chatting about menus, organizing work by event, and using her price lists.

The collection holds 97 articles in seven groups. Rosa can begin with "Get started with Claude" (8 articles), then move to "Conversation management" (12 articles) or "Features and capabilities" (44 articles) as her questions become more specific.